**Q: I figured my runner wrapper runs once per session, and I end it by calling Claude Code at a fixed install path. Anything wrong with that?**

Two things. First, the Claude Code self-hosted runner (public beta on Team and Enterprise plans) launches your wrapper script in place of the Claude Code binary every time it starts a session, and that includes resumes and requeues, so the wrapper can run more than once for one session.

Second, finish with `exec` into `CLAUDE_RUNNER_CLAUDE_BIN`, the absolute path to the runner's own Claude Code binary:

```bash
exec "$CLAUDE_RUNNER_CLAUDE_BIN" "$@"
```

Using `exec` makes signals and exit codes propagate correctly, and the variable passes control to the pinned binary without a hardcoded install path.